**`/heapdump` and message text**

`/heapdump` writes a heap snapshot from Claude Code. Version 2.1.359, released January 5, 2027, changed it to leave message text out of that snapshot. The snapshot still holds sizes and the names of classes, functions and properties, and those names can come from your data. To keep the message text in the snapshot, add the flag:

```
/heapdump --with-text
```